**One team per session**

"One team per session" is a current limit of Claude Code agent teams, which are experimental. An agent team is a group of Claude Code instances, made up of a lead session and its teammates. A session has exactly one team, and that team is scoped to the session. You can't create additional named teams, and you can't share a team across sessions.